`google-sheets-api-read-planning` is one of the skills included in Google Sheets Skills - Automations.app, a plugin in the Claude marketplace made by Automations.app. Its listed purpose has two parts. It plans range reads through the Google Sheets API, and it debugs authorized reporting in cases where values, formulas, or ranges differ. The plugin's listing describes its Sheets API planning as read-only.